**Q: When enterprise-search gets too few hits and loosens my query, what does it drop first?**

Date filters go first. The search-strategy skill in the enterprise-search plugin (anthropics/knowledge-work-plugins) tells Claude to broaden a query when the initial searches return too few results, and it sets an order for removing constraints:

1. Date filters are removed, so the search covers all time.
2. Source or location filters come off next.
3. Less important keywords are dropped after that.
4. Finally, only the core entity or topic terms are kept.

For a chat query such as `aurora in:#engineering after:2025-01-15`, that order would remove the `after:2025-01-15` date filter before the `in:#engineering` location filter.